**If my Claude Managed Agents session hits its budget in the middle of a script, does everything halt on the spot? Async tools are enabled.**

Not necessarily. With async tools in Claude Managed Agents (beta), the agent makes tool calls from short scripts that it writes, and work can still be open when spending reaches the cap. When a session budget is set, the server checks it at two moments: before each model request, and when a script makes a call. Open work can continue at the cap, which means that the session's list cost can end up past the budget.

Two related constraints matter for planning. The budget has to go in the request that creates the session, since it can't be added afterward, and the `async_tools` setting can't be changed later either.